**Setting plugin options after installing in VS Code**

How a person supplies a plugin's `userConfig` values after installing it in the Claude Code VS Code extension depends on the version. Before v2.1.285 no options form appeared there, so the route on those versions is `/plugin configure <plugin>@<marketplace>` in a terminal session. From v2.1.285, a form follows the install and covers unset `required` options that have no `default`, while the plugin's options form handles the rest. These installs happen in the extension's Manage plugins dialog.